A gap between a workflow run's creation and its start is possible in the Claude Managed Agents beta, so a dashboard should treat the two as distinct moments. With dynamic workflows turned on for the agent, creation arrives as `workflow_run.created`. Next comes a status event, although an interrupt may mean that none follows. The status marking the start is `workflow_run.status_running`, but a run that begins idle might see `workflow_run.status_idle` ahead of it.